# How to set up Claude Code on your phone

The Claude app for iOS and Android works as a client for Claude Code sessions, so you can start tasks, watch their progress and steer them from a phone. It reaches cloud sessions and projects, both in the cloud, and it reaches a session on your own computer through a feature called Remote Control.

**Step 1: Install the app.** Get the Claude app from the iOS or Android app store. An iPad uses the same iOS app. If a Claude Code session is already open on your computer, this command saves you a search:

```text
/mobile
```

It shows a QR code for claude.ai/mobile, an address that opens the correct app store for the phone that scans it. Typing `/ios` or `/android` produces the same result.

**Step 2: Sign in.** Use the claude.ai account that you use for Claude Code. If you belong to an organization, sign in to that same organization. Both cloud sessions and Remote Control depend on a claude.ai account, which means you cannot reach them with an Anthropic Console API key or from a third-party provider such as Amazon Bedrock.

**Step 3: Open your sessions.** Tap **Code** in the app's navigation. When the tabs appear as icons only, look for the square with `< >` inside it. To go straight to a new session, open claude.ai/code/new on the phone, which starts a new Code session in the app.